**Q: First project with schema-constrained replies from Claude Opus 5.6! Once the response arrives, which part do I actually parse?**

Begin with `stop_reason`, before you parse anything. With structured outputs in the Claude API (a JSON schema in `output_config.format`), values such as `max_tokens`, `refusal` or `schema_enforcement_failed` mean the JSON may be incomplete, off-schema or missing.

When `stop_reason` is `end_turn`, take the JSON from the last `text` block in `content`, not the first. In Python:

```python
if response.stop_reason == "end_turn":
    json_block = [b for b in response.content if b.type == "text"][-1]
```

After decoding, look values up by key. Their order can vary, so code that expects `title` to come before `author` because the schema lists them that way can break.